Most material from an architecture firm's project library reaches Claude without trouble, but a few items stop the Python assistant with `UnsupportedMCPValueError`. The developer inspects them and sees that the Model Context Protocol (MCP) server sent a pointer to another document instead of the document.

That pointer is a resource link, one of the values that can make the Anthropic SDK's client-side MCP conversion helpers fail. Resolve the link with your MCP client before converting: read the resource it refers to, then convert the result.

```python
from anthropic.lib.tools.mcp import mcp_resource_to_content

# linked_uri holds the address that the link points to
resource = await mcp_client.read_resource(uri=linked_uri)
block = mcp_resource_to_content(resource)
```

The same error can also come from an unsupported content type or MIME type. In Go the equivalent is `UnsupportedValueError`, returned rather than thrown, and in Java and C# it is `AnthropicInvalidDataException`.